**Writing a bug-fixing agent in TypeScript**

One import and one `for await` loop are enough for a TypeScript script that has Claude inspect `utils.py` and fix what would crash. The loop header states the task, pre-approves the `Read` and `Glob` tools and auto-approves file edits, and the loop body handles each message. The imported function is `query`, from the Claude Agent SDK package `@anthropic-ai/claude-agent-sdk`.

```typescript
import { query } from "@anthropic-ai/claude-agent-sdk";

for await (const message of query({
  prompt: "Review utils.py for bugs that would cause crashes. Fix any issues you find.",
  options: { allowedTools: ["Read", "Glob"], permissionMode: "acceptEdits" }
})) {
  console.log(message);
}
```